Who the client and counterparty are, the matter type, key facts and overrides go in `matter.md`. A dated record of events, decisions, drafts and reviews goes in `history.md`, loose working notes go in `notes.md`, and skill outputs for the matter can go in an optional `outputs/` subfolder. All of these sit in `~/.claude/plugins/config/claude-for-legal/employment-legal/matters/<slug>/`, where `<slug>` is the matter's short name. This is the storage layout of the matter-workspace skill in the employment-legal plugin of Anthropic's claude-for-legal repository.